**Q: I keep hearing Anthropic talk about "AI fluency." Is that just a fancy way of saying you're good at writing prompts?**

It covers more than prompt writing. Anthropic's AI Fluency Framework defines AI Fluency as the ability to interact with AI systems in ways that are effective, efficient, ethical, and safe. Two of those four qualities concern getting good results without waste, and the other two, ethical and safe, concern how responsibly you work with the system. The framework breaks this ability into four competencies: Delegation, Description, Discernment, and Diligence. Describing what you want is therefore only one piece. Deciding what to hand over, judging what comes back, and carrying responsibility for the finished work also count toward fluency.